A developer who sends Claude Fable 5.2 a request on the Claude API without choosing an effort level gets the default, which is `high`. Beginning there is the advised approach when it is unclear how much thinking and token use a workload needs. Run your own evals at that setting first, then test lower levels such as `medium` or higher ones such as `xhigh` to see whether the use case calls for a change.